To scrape monitoring data from a Claude Code self-hosted environment (public beta, Team and Enterprise plans), point Prometheus at the port each process already uses for health checks. A runner, which runs cloud sessions on your machines, exposes series prefixed `claude_code_self_hosted_runner_` on the port that answers its `/healthz`. If you also run the autoscaling orchestrator that launches runners when sessions queue, it publishes separate series on its own `/healthz` port. For both processes the request is `GET /metrics`.